A developer for a fitness-class booking app has just set an agent to run Friday nights. He never trusts his cron syntax, and his usual test is to wait a week and see whether anything happens.

With scheduled deployments in Claude Managed Agents (beta header `managed-agents-2026-04-01`), the create response answers the question at once. It is a deployment object with a `depl_` ID prefix:

```json
{
  "id": "depl_01xyz",
  "status": "active",
  "paused_reason": null,
  "schedule": {
    "type": "cron",
    "expression": "0 20 * * 5",
    "timezone": "America/New_York",
    "last_run_at": null,
    "upcoming_runs_at": ["2026-05-09T00:00:00Z", "2026-05-16T00:00:00Z", "2026-05-23T00:00:00Z"]
  }
}
```

Alongside `status` and `paused_reason`, the `schedule` object holds `last_run_at` and `upcoming_runs_at`. The second lists the next fire times, and checking it confirms that the schedule parses as intended. These timestamps fall a week apart at midnight UTC, which matches Friday 8 PM in New York on those dates.